Legacy zero data retention, abbreviated Legacy ZDR, does not by itself give an organization access to Claude Fable 5.2 (`claude-fable-5-2`). The model requires data to be retained for 30 days, and for that reason it isn't available under Legacy ZDR. One exception exists: Anthropic can expressly authorize its use. Without that express authorization, an organization on Legacy ZDR cannot use Claude Fable 5.2.